**I have a Plugin whose manifest says 1.2.0. What exactly goes in the two path slots when fetching a version from the Plugins API?**

The Get Plugin Version endpoint, `GET /v1/organizations/plugins/{plugin_id}/versions/{version}`, takes IDs in its path. Put the Plugin's ID, which starts with `plugin_`, in `plugin_id`. For `version`, supply either a Plugin Version ID, which starts with `pluginver_`, or the literal word `latest` to get the newest version. A number like `1.2.0` is the kind of value that appears in the response's `manifest_version` field; the path asks for the `pluginver_` ID or `latest`. The Plugins API is for Claude Enterprise organizations only, excluding those with HIPAA readiness enabled.

```
/v1/organizations/plugins/plugin_01JyHfbRkZvD1gW7oTqXc3Ne/versions/pluginver_01KaZmQpRsTuVwXyZ2b4c6d8
/v1/organizations/plugins/plugin_01JyHfbRkZvD1gW7oTqXc3Ne/versions/latest
```